**Decision guide: written criteria, the eligibility list, or direct application**

A platform on Claude Platform that offers zero data retention (ZDR) to its own customers (end customers) has to establish who is eligible on the models that the eligibility check covers. These questions, taken in order, show which route applies.

**Has Anthropic told you that your end customers apply to Anthropic directly?** If so, don't run the check yourself. Follow the process for letting end customers apply for zero data retention.

**Does the end customer have a direct agreement with you?** Without one, the end customer isn't eligible, whether or not it appears on the list or meets your approved criteria.

**Has Anthropic approved your eligibility criteria in writing?** If it has, apply those criteria to each end customer and record three things: the criteria, the date, and the result. When you mark an end customer that meets them, set the type to `policy`. If you have no written approval, get Anthropic's eligibility list, which your company receives only after accepting the Platform Zero Data Retention terms.

**Did an end customer fall short of the written criteria?** That result doesn't settle the matter. Check the end customer against the eligibility list too, since a listed company with a direct agreement is eligible.

**Is the end customer neither on the list nor within approved criteria?** Don't start serving it with ZDR. On the covered models, it gets standard data retention.

An end customer with a direct agreement therefore qualifies in one of two ways: by being on Anthropic's list, or by meeting criteria that Anthropic approved in writing.